Tomás builds a mod for Claude Code that shows a gallery of design mockups in its own pane. His list is longer than the pane, and he wants each picture and its frame to act as a single thing to press.

Claude Code 2.1.337 covered both needs. It added `overflowY="scroll"` for a mod's pane, which addresses the long list. It also added picture cards: in the terminal, a `Button` can hold `Box` and `Image` elements as one control.

Three more features for mods arrived in the same release:

- unbound chords in `ui.key`
- a spinner for a running `Progress`
- clickable file paths in a mod's Markdown

With the last two, Tomás can show a spinner while a `Progress` is running, and the file paths in his mod's Markdown can be clicked.